**Q: We're building an internal dashboard on Anthropic's Usage and Cost API, and lots of people will keep it open all day. How often can we hit the endpoints? Does paging through a big export have to go slowly too?**

For sustained use, the legacy Usage and Cost API for Claude Console organizations supports polling once per minute. Short bursts can go faster, and downloading paginated data is one such burst, so you don't need to wait a minute between pages of an export.

For a dashboard that refreshes often, cache the results from `/v1/organizations/usage_report/messages` and `/v1/organizations/cost_report` and serve viewers from the cache. Usage typically takes up to about 30 minutes to appear, and cost data is daily, so rapid polling would mostly return figures you already have.